Agent Proxy is the Claude Tag component that injects credentials at the network boundary, outside the sandbox, when Claude calls a service from Slack. After an admin saves an edit to a credential or a domain entry, Agent Proxy starts applying it within about a minute. The edit reaches existing threads as well as new ones.